**Q: What wording does the Cookbook's Pinecone RAG example use to get search terms out of Claude? How many does it ask for?**

It asks for five. In the Claude Cookbook recipe "Retrieval-augmented generation using Pinecone" (February 18, 2024, Python, written for claude-2.1), the prompt gives Claude the user's question and requests a list of 5 very diverse keywords for searching products on Amazon. It also fixes the output format: JSON with one property, "keywords", holding a list of strings, followed by the instruction "Only output valid JSON."

```python
def create_keyword_prompt(question):
    return f"""\n\nHuman: Given a question, generate a list of 5 very diverse search keywords that can be used to search for products on Amazon.
The question is: {question}
Output your keywords as a JSON that has one property "keywords" that is a list of strings. Only output valid JSON.\n\nAssistant:{{"""
```